On Monday morning Leila, a junior analyst at a hotel chain, finds that Elasticsearch's machine learning gave a quiet Sunday a high score and a busy Friday a low one. Her manager asks what the numbers mean, and she cannot say.

The Elastic plugin for Claude has a skill for this question, named elasticsearch-anomaly-detection-explainer. It explains Elasticsearch ML anomaly detection scores, model behavior and result interpretation. It is meant for use when a user asks why a score is high or low, how the model learns, or what the numbers mean. Leila's questions about Sunday and Friday are exactly the first kind, and her manager's is the third. This skill explains results, while creating and managing the detection jobs is handled by the plugin's elasticsearch-anomaly-detection skill. The plugin is listed in the Claude plugin marketplace on claude.com.